**Continuing a chat past the context limit**

In the early days of AI chat, hitting the context limit meant starting over. A long conversation with Claude can now keep going: as the context window gets close to full, the app has Claude write a summary of everything up to that point and swaps it in for the earlier history. The window can feel infinite as a result, but some details may not survive the summary. This process is called compaction.